Opening Anthropic's Verification Portal from an internal organization too early can prevent that organization from being linked later. The risk concerns Claude Platform companies that serve customers from a separate organization. They should apply from the organization that serves customers, wait for approval, and then link the internal organization. Linking other Claude organizations becomes possible after approval for the beta Enterprise Frontier Safeguards (EFS) program.